**I don't care how many edits were made. I'd like to know how many Cowork sessions changed files at all. Is there a number for that?**

Yes: `cowork_metrics.sessions_with_file_edits_count` in the List User Activity response (`GET /v1/organizations/analytics/users`, for Claude Enterprise organizations, using an API key with the `read:analytics` scope). It counts distinct Cowork sessions that had at least one successful file-edit tool call. Over a date range the value is approximate, with a typical error under 2%. Two situations produce null: the file-edit metrics are not enabled for your organization, or the row is an aggregated one where a distinct count cannot be computed.